**Okay, this surprised me: I tweaked my own artifact and Claude asked me to approve the desktop app's permissions all over again. Is something broken?**

Nothing is broken. With Claude's "Install as app" feature, the permission you grant covers only the current version of the app. Claude therefore asks again after every update, and your own edits count as updates too. One exception is worth knowing about: if part of the app comes from another website, that part can change without Claude asking you again. The feature, which installs Claude artifacts as Mac and Windows apps, was announced in beta on November 24, 2026.